For agents and assistants built on Claude, prompt caching, which reuses a stored prompt prefix, helps in three scenarios. Conversational agents get lower cost and latency over extended exchanges, most of all when instructions are long or documents have been uploaded. Agentic tool use performs better across multiple tool calls and iterative code changes, where each step typically needs a new API call. Coding assistants improve auto-complete and code base Q&A by keeping relevant sections or a summarized code base in the prompt.